A platform engineer, Malik, has set up customer-managed encryption keys (CMEK) for Anthropic Workspaces before, and he remembers a separate value used while the key was being validated. His new employer is on Claude Platform on AWS, and he cannot find that value.

The Anthropic Terraform provider's documentation for the `anthropic_workspaces` data source explains why, under `compartment_id`, the identifier of a Workspace's encryption compartment. The required key configuration in the CMEK integration guide includes a separate validation value unless the organization is on Claude Platform on AWS. On that platform there is none: the organization's own key is validated against the Workspace's own `compartment_id` when it is attached. Order therefore matters. If Malik's key policy uses the compartment condition, he must add the Workspace's `compartment_id` to it first and attach the key afterwards.